Missed firings are not made up when a paused deployment in Claude Managed Agents (beta) comes back. Say an hourly cron deployment is paused at noon and resumed in the late afternoon. The hours in between are skipped, and the first scheduled session after the resume comes from the next hourly occurrence. The call that resumes it this way is UnpauseDeployment, sent as `POST /v1/deployments/{deployment_id}/unpause` or through `client.beta.deployments.unpause` in the Python and TypeScript SDKs.